Months into a warehouse relocation, an operations manager cannot remember which call settled the move date, or which contact at the freight company she talked to in spring. Dozens of meetings have piled up, and rereading them one by one would take an afternoon.

According to its Claude marketplace listing, the Tactiq plugin treats "meetings as context", meaning her past calls become material that Claude can draw on when she asks a question. The listing names three kinds of question: what was decided, who you spoke with, and what has come up across any call. It sums up the scope as "Your entire meeting history, answerable." With Tactiq added to Claude, she can ask what was decided about the move date, who she spoke with at the freight company, or what has come up about loading docks across her Google Meet, Zoom and Microsoft Teams calls.